`bigid-create-assessment-template`, a skill in the BigID plugin for Claude, builds and creates a brand-new BigID PIA custom template. The plugin's marketplace listing defines that template as the reusable form definition. The skill can work from an uploaded Word, Excel or PDF document. If the user provides no document, it builds the template by interviewing the user instead.